Kristy Crabtree of the International Rescue Committee (IRC) explained why data agility is crucial in humanitarian work when she discussed the IRC's Claude dashboard pilot in Burkina Faso with Anthropic. Getting funding for a program takes a lot of advance planning, she said, so a proposal for a mobile outreach program leads to a mobile outreach program even if things change on the ground. If the IRC learns in real time that a community-based service model would be more effective, for example after a flood or drought that no one could have planned for, pivoting can be difficult.